"I'm logged in with my personal Claude account, but I need to approve this for work." A support team can tell this customer to check the account shown on Anthropic's approval page and change to the work account there. Another customer may report a sign-in prompt despite being signed in, which the page can also present. Both behaviors belong to the approval page for Linked billing, the beta feature of the Claude API that bills an app's usage to the customer's Claude organization.